A high school teacher wants a simple quiz tool for his class and has never written a line of code. He asks whether describing the idea in ordinary language could be enough. Replit is built for that. Anthropic's Problem Solvers page describes it as the place where anyone can take an idea and build it in natural language, with no coding experience required.

He would have plenty of company. The page says that over 50 million users are doing exactly that on Replit, many of them discovering for the first time that they have permission to build. It also says that none of this works without the right model, and that Replit chose Claude in early 2024 for its coding capabilities.